Porting an older request body to Claude Fable 5, 5.1 or 5.2, Claude Sonnet 5.6, or Claude Opus 4.7, 4.8, 5, 5.5 or 5.6 involves two edits that each avoid a Claude API 400. First, remove every sampling control, meaning `temperature`, `top_p` and `top_k`. Second, drop the fixed token allowance for thinking, `budget_tokens`, and send `thinking: {type: "adaptive"}` in its place. Leaving either kind of field in the payload is enough to get the request rejected on these models.